A Team or Enterprise Primary Owner who wants the organization's Claude conversations together with its user data can obtain both through the organization data export. Expectations should be set for what arrives: any artifacts are listed as links, and documents Claude produced in Word, Excel, PowerPoint, or PDF format will be missing. Attestation data from the security center is also excluded from the export.